An operations manager oversees two agents built on Sonnet 4.6, one that researches on the web and one that works through shell commands. She assumes that letting them ask a bigger model for help would raise her bill.

Anthropic's evaluations, reported on April 9, 2026 with the launch of the advisor tool, point the other way. The advisor tool lets an executor model, which runs the task, consult an advisor model for guidance. Sonnet 4.6 with an Opus 4.6 advisor improved scores on both BrowseComp and Terminal-Bench 2.0 while costing less per task than Sonnet 4.6 alone.

All of these runs had thinking turned off, and Sonnet 4.6 ran at medium effort. BrowseComp runs used web search and web fetch tools; Terminal-Bench 2.0 runs used bash and file editing tools. Anthropic recommends that developers also test the pairing on their own eval suites.